**Reading the error type of a failed batch request (Ruby)**

*Claude API Ruby SDK, Message Batches. Some entries come back errored. Where's the error type? I was looking one level down, directly on `result.error`.*

Go one level deeper. For a Message Batch result whose `type` is `:errored`, the error type is at `result.error.error.type`. The repeated `error.error` looks like a typo, but the object is nested that way.

```ruby
client.messages.batches.results_streaming(batch.id).each do |entry|
  result = entry.result
  if result.type == :errored
    puts "[#{entry.custom_id}] #{result.error.error.type}"
  end
end
```

Printing `entry.custom_id`, the label you assigned to the request at creation, shows which request failed. That matters because batch results arrive in any order.